An engineer who runs Claude Code through a third-party cloud platform (Amazon Bedrock, Google Cloud, or Microsoft Foundry) produces sessions with no retrievable transcript. So does one who authenticates with a Claude Console Developer API key. Claude Code cloud sessions are also uncaptured, and that includes cloud scheduled tasks, previously known as routines, unless the cloud session belongs to a project in the new projects experience (beta coverage). These are coverage boundaries of Compliance API session transcripts.